The `view` and `str_replace` commands of Claude's Text Editor Tool carry different inputs. A `view` request includes a `path`, as in `{"command": "view", "path": "./main.py"}`. A `str_replace` request includes three values: `path`, `old_str` and `new_str`. A Python handler for version `text_editor_20250728` (Claude 4 and later) reads them from `tool_input`, the input of the tool use request:

```python
path = tool_input.get("path", "")
old_str = tool_input.get("old_str", "")
new_str = tool_input.get("new_str", "")
```